`max_characters` is an optional parameter in the definition of the Claude API text editor tool. It controls truncation when large files are viewed. Only `text_editor_20250728` and later versions of the tool are compatible with it. This definition sets the length to 10000 characters:

```json
{
  "type": "text_editor_20250728",
  "name": "str_replace_based_edit_tool",
  "max_characters": 10000
}
```